**Which roles are legal in an eval trace file? I've been writing `human` and `bot`.**

Those two aren't among them. In the `/claude-api build-eval` layout, `traces/<id>_rep<k>.json` stores the full conversation for one case and rep as a JSON list of turns. Each turn has the shape `{role, content, thinking?, name?, attachments?}`, where the last three fields are optional. `role` must be one of `system`, `user`, `assistant`, `tool_call` or `tool_result`.

```json
[
  {"role": "system", "content": "You answer shipping questions."},
  {"role": "user", "content": "Do you ship to Norway?"},
  {"role": "assistant", "content": "Yes, we do."}
]
```

Map `human` to `user` and `bot` to `assistant` when your runner writes the file.